An engineer at a freight-booking company maintains a script that registers where Claude API trace data gets sent, so that it appears in the team's monitoring system. The script still attaches a beta header to each call, and a reviewer wants to know whether that line is needed.

It isn't. OpenTelemetry export on Claude Platform, the capability that sends spans for API requests to a destination the organization configures, left beta on December 16, 2026. The telemetry destinations API, which the script calls, no longer requires this beta header:

```
telemetry-destinations-2026-08-11
```

The engineer can move the script to calls without the header, and new tooling that manages telemetry destinations doesn't need to send it. Anthropic provides guidance on migrating from the beta, which the engineer should read before making the change.